**Keeping customer tokens out of debug output**

*I print my state objects constantly while debugging. How does Anthropic's Python refresh sample for Linked billing model a customer's tokens so they don't end up on screen?*

Both secrets are declared with `field(repr=False)`, so printing the dataclass omits them. The sample, written for Claude Platform OAuth (beta), keeps one record per connection, the tie between a customer's Claude organization and one of your user profiles:

```python
from dataclasses import dataclass, field

@dataclass
class ConnectionTokens:
    refresh_token: str = field(repr=False)
    access_token: str = field(repr=False)
    expires_at: int  # Unix seconds
    refresh_expires_at: int  # Unix seconds
    on_hold: bool = False
    hold_reason: str | None = None
```

`on_hold=True` means the refresh token might have been used, and `hold_reason` is `"lost"` or `"invalid_grant"`. Persistence is yours to write: implement `load_tokens(connection_id)` and `save_tokens(connection_id, tokens)` against your own secret store.